Teams upgrading from Claude Fable 5.1 and teams coming over from a Claude Opus model share a question: what is different once requests go to `claude-fable-5-2`? Anthropic answers it for both paths in one place on Claude Platform. The changes involved in each of these two moves are laid out in the Claude Fable 5.2 migration guide.